# Self-test: true or false for a Claude Opus 4.8 to Claude Fable 5.2 migration

Judge each statement about Messages API code, then read the answer.

**1. A 700-token prompt too short to cache on Claude Opus 4.8 needs a code change to cache on Claude Fable 5.2.**
False. The minimum cacheable length falls from 1,024 tokens on Claude Opus 4.8 to 512 on Claude Fable 5.2. A prompt of 700 tokens clears the new floor and can create a cache entry with the code unchanged.

**2. A Priority Tier commitment covers traffic after the move.**
False. Priority Tier is supported on Claude Opus 4.8 but not on Claude Fable 5.2, so capacity has to be planned separately.

**3. With the advisor tool (beta), a Claude Fable 5.2 executor, the model running the request, can keep Claude Opus 4.8 as its advisor.**
False. It accepts Claude Fable 5.2 or Claude Mythos 5.2 and no other model.

**4. After that advisor swap, the client can no longer log the advice text.**
True. A Claude Opus 4.8 advisor returns plaintext, whereas these two return an encrypted `advisor_redacted_result` block. Any code that depends on reading the advice must be removed.

**5. The Claude Opus 5 migration checklist is irrelevant to Claude Opus 4.8 code.**
False. Work through it with `claude-opus-4-8` as the model ID being replaced. Where the Claude Opus 4.8 guidance differs, that guidance wins.

**6. An effort setting tuned on Claude Opus 4.8 should be copied across.**
False. Run a new effort sweep, comparing the levels on your own evals with Claude Fable 5.2.